A technical writer documenting his company's Zoom integration notices two calls with exactly the same description. He suspects a copy-and-paste duplicate and is about to delete one row from his table.

The rows describe separate endpoints of the Zoom Workforce Management API. In the Zoom plugin's reference in Anthropic's knowledge-work-plugins repository, both carry the summary "List all schedule agents", but they sit under different tags (named groups of operations) with different paths:

```
GET /workforce-management/schedules/agents
GET /workforce-management/reports/schedules/agents
```

The first is the only endpoint under the Schedules tag, and its operation ID is `listSchedules`. The second belongs to the Reports tag, has `reports` in its path, and uses the operation ID `listScheduleAgents`. He keeps both rows and labels them by path and operation ID, since the summary alone cannot tell them apart.